**How to create a memory with the Claude API on Amazon Bedrock (beta)**

A memory store holds memories, and each memory is a text document saved at a path. The beta Create a Memory endpoint on Amazon Bedrock adds one such document to a store.

1. **Find the store's ID.** It is a string of the form `memstore_...`, and it fills the `memory_store_id` path parameter. This value decides which store receives the new memory.
2. **Build the URL.** The route is `POST /anthropic/v1/memory_stores/{memory_store_id}/memories`, served from `https://bedrock.$AWS_REGION.amazonaws.com`.
3. **Write the JSON body.** It has two parameters. `path` is a string that says where the memory sits in the store, and `content` (string or null) carries the memory's UTF-8 text.
4. **Add the Anthropic headers.** `anthropic-version` is an optional string, and `anthropic-beta` is an optional array of `AnthropicBeta` values. The request below sends `2026-10-21` for the first and `managed-agents-2026-04-01` for the second.
5. **Sign the request.** The call below is signed with AWS SigV4. The `--aws-sigv4` option names the region and the `bedrock` service, `--user` supplies the access key ID and the secret access key, and the `x-amz-security-token` header carries the session token.

```bash
curl https://bedrock.$AWS_REGION.amazonaws.com/anthropic/v1/memory_stores/$MEMORY_STORE_ID/memories \
    -H 'Content-Type: application/json' \
    -H 'anthropic-version: 2026-10-21' \
    -H 'anthropic-beta: managed-agents-2026-04-01' \
    --aws-sigv4 "aws:amz:$AWS_REGION:bedrock" \
    --user "$AWS_ACCESS_KEY_ID:$AWS_SECRET_ACCESS_KEY" \
    -H "x-amz-security-token: $AWS_SESSION_TOKEN" \
    -d '{
          "content": "content",
          "path": "/P"
        }'
```

Set `AWS_REGION`, `MEMORY_STORE_ID`, `AWS_ACCESS_KEY_ID`, `AWS_SECRET_ACCESS_KEY` and `AWS_SESSION_TOKEN` in the shell before running the command. It stores the text `content` at the path `/P` in the chosen store.